Policy drift, where a sandbox allows something that `policy.yaml` does not, can be tested in the OpenShell quickstart for Claude Managed Agents. The `SESSION_ID` and `ENVIRONMENT_ID` placeholders are filled in to produce `boundary.yaml`, and the live policy is exported with `openshell sandbox get "$sandbox" --policy-only > sandbox.yaml`. Exit 0 with `result: within_boundary` is the only clean outcome, and every non-zero exit is treated as drift. Exit 1 with `result: exceeds_boundary` comes with a counterexample such as `example.com:443`. The comparison covers the two policies and not the agent's actions. It is run by `openshell-prover`:

```sh
openshell-prover check sandbox.yaml --boundary boundary.yaml
```